A site reliability engineer's collector turns away any request that lacks a credential. She needs Anthropic's span deliveries to carry one each time.

The Anthropic Terraform provider offers the `headers_wo` argument on `anthropic_beta_telemetry_destination` for this. It is a sensitive, write-only map of strings holding request headers that the API sends with every delivery, typically the collector's authentication header, such as `authorization`.

```terraform
resource "anthropic_beta_telemetry_destination" "collector" {
  endpoint_url       = "https://gateway.example.com"
  workspaces         = { all = {} }
  headers_wo         = { authorization = var.collector_auth }
  headers_wo_version = 1
}
```

She can't read the credential back later, because the API never returns header values. Reads show only `header_names`, so she can confirm that `authorization` is registered but not what it holds. Setting a write-only argument needs Terraform 1.11 or later.